# Questions and answers: migrating a personal Claude account to Team or Enterprise

**Who can start a migration?**
If your personal Claude account (Free, Pro, Max, or Ultra) uses the same email address as your organization, you can start a voluntary migration on either a Team or an Enterprise plan. An admin claiming accounts on the organization's domain is possible on Enterprise only. Much of your work may be able to move, but not all of it.

**How long does it take, and what happens afterward?**
Expect a few minutes in most cases. You're then signed out on every device, and you sign back in with the same email address. Your chat list may need some time to fill in, while search by chat title is available immediately.

**Will my organization see my old conversations?**
Yes. It can access whatever moved just as it accesses its other data, and its Primary Owner can export it. A data retention policy set by the organization applies to the moved content as well.

**Can I download my data export after the move?**
Don't plan on it. The export's link stops working once the personal account closes, so export your data and download the file before you begin. Original uploaded files aren't included in it.

**I shared an artifact with anyone who has the link. Does the move end that sharing?**
Usually the public link stops working, and the artifact itself can still move as a private copy. Some shared links may survive, however, and sharing can't be changed after the personal account closes. Turn sharing off ahead of time for any artifact you don't want left shared.